The `oauth_exchange` callback contract on a self-hosted Claude Managed Agents server is one `POST` request and one `200` reply. To get a short-lived model gateway token, the server sends your HTTP callback a body like this:

```json
{
  "version": 1,
  "purpose": "inference",
  "session": {
    "id": "sesn_011CZkZAtmR3yMPDzynEDxu7",
    "agent_id": "agent_011CYm1BLqPXpQRk5khsSXrs",
    "environment_id": "env_01595EKxaaTTGwwY3kyXdtbs"
  },
  "principal": {
    "issuer": "https://login.example.com/oauth2/default",
    "subject": "00u1a2b3c4d5e6f7g8h9"
  },
  "request_id": "req_011CSHoEeqs5C35K2UUqR7Fy"
}
```

The callback returns the assertion, a signed statement that is usually a JSON Web Token:

```json
{ "assertion": "<signed JWT>", "reuse": "session" }
```

Write the callback to ignore any request field that it doesn't recognize.